**What's the right way to give Claude a table of sensor readings when I want analysis and charts, and not just a read-through?**

Upload the dataset through the Claude Files API for the code execution tool, then reference it in your Messages API request with a `container_upload` content block. That block is the one meant for data analysis and visualization:

```json
{
  "type": "container_upload",
  "file_id": "file_011CNha8iCJcU1wXNR6q4V8w"
}
```

Set `file_id` to the `id` that the upload returned. The other routes, including the content in a `text` block or uploading it as `text/plain` for a `document` block, have the data read as text. Files that the code execution tool creates, such as charts, can be downloaded through the Files API afterwards.